From about 12 engineers in January to more than 800 people by September 23, 2026: that is the growth in Claude usage that Anthropic reported for one marketing agency. By that date, Claude ran in the agency's finance operations, in its client deliverables and in the models built into its own products. The agency was Power Digital, which builds the Nova platform for its teams and clients.